The confusion-factors table in the memo from the ip-legal clearance skill (Anthropic's claude-for-legal repository) gives each likelihood-of-confusion factor a one-line flag and a direction: weighs toward conflict, against conflict, or mixed.

```markdown
| Factor | Flag | Direction |
```

The template lists eight factors: similarity of marks, similarity of goods or services, channels of trade, consumer sophistication, strength of prior mark, intent, actual confusion, and likelihood of expansion (bridge-the-gap). The entries are flags for attorney review.